Late one evening, Kwame, who maintains internal tools for a sales team, finds that his script receives the link to each recorded Zoom call but fails to retrieve the video. The script simply requests the link with nothing else attached.

The Zoom plugin's recording pipeline example, in Anthropic's knowledge-work-plugins repository, points to a likely cause. It says recording files should be downloaded using authenticated requests, because the `download_url` given for a recording often requires an Authorization header. Among its common pitfalls it lists following `download_url` without attaching a bearer token, the access token sent in that header. Kwame's fix is to change the download step so that every request to `download_url` carries an Authorization header with his bearer token, rather than treating the address as a public link that anyone can open.